**Review: a developer's checklist for keeping Claude Code on a Max plan only**

A developer with an individual Claude Max plan, previously logged in through Claude Console pay-as-you-go (PAYG), drafted this checklist:

```
1. In Claude Code, run /login and use my Claude credentials
2. Turn off auto-reload inside Claude Code
3. Done: only my plan allocation gets used
```

**Step 1 is correct but incomplete.** Running `/login` does switch a Console PAYG session to the subscription, provided the plan is active. To stop the API credit option from appearing at all, log out and back in from the terminal:

```
claude auth logout
claude auth login
```

Authenticate with the Max credentials alone (the same applies on Pro and Ultra), and add no Claude Console credentials during login. Claude Code then uses the plan and no longer prompts for API credits at the limit.

**Step 2 points to the wrong place.** Auto-reload, which adds API credits automatically when the balance runs low, is an optional Claude Console feature controlled in the Console Billing settings. It matters for Claude Code only when API credits have been chosen.

**Step 3 misses two cases.** Usage credits, which let a subscriber continue past plan limits, remain available to Claude Code if they are turned on, so turn them off in Settings > Usage. Also check for an `ANTHROPIC_API_KEY` environment variable. When it is set, Claude Code authenticates with that key instead of the subscription (Pro, Max, Ultra, Team, or Enterprise), and the work incurs API usage charges.